**Q: I want a report of every Claude Message Batch that hasn't finished yet. If I pass `limit=20` in Python, will I miss some when there are lots of them?**

You won't, provided that you iterate over the call's return value. `for batch in client.messages.batches.list(limit=20):` in the Anthropic Python SDK moves across all pages of Message Batches and doesn't stop after the first one. Each batch that it yields has an `id` and a `processing_status`, which is enough for your report:

```python
for batch in client.messages.batches.list(limit=20):
    if batch.processing_status != "ended":
        print(batch.id, batch.processing_status)
```

A finished batch has the status `"ended"`, so the filter keeps the rest. Reading `.data` from the returned object would limit you to the current page.